**Tool errors in Claude Code**

Tool errors are the group of Claude Code runtime errors that come from Claude's own tool calls. Examples include `No such tool available` and the message that an MCP server is disabled. Claude corrects most of them on its own, so the user usually has nothing to change. Some do need a change from the user, such as turning a needed MCP server back on from `/mcp`. These errors apply across the Claude Code CLI, the Desktop app and cloud sessions, since all three wrap the same CLI.